Elena has used the Claude Code CLI with an API key for months. Now she wants to try cloud sessions, so she starts `claude` and types `/web-setup` to connect GitHub. The command menu shows `No commands match "/web-setup"`.

That message means the command is hidden. The same is true when submitting it returns `Unknown command: /web-setup` or says it's unavailable. The usual cause is being authenticated with an API key or a third-party provider, which matches Elena's setup.

The fix has three steps, in this order:

1. Remove any credential that takes priority over a `/login` sign-in.
2. Restart Claude Code.
3. Run `/login` and sign in with her claude.ai account.

Organization settings can hide the command as well, such as the Quick setup toggle on Team and Enterprise plans.